**Q: "Safe to run unattended." Meaning what, exactly, for morning-plant-pulse?**

The morning-plant-pulse skill in the Claude for Manufacturing plugin defines it as three properties, each treated as a real constraint. First, the run asks nobody anything, since no one is present at 4am to answer. Second, it is idempotent: running it again for the same production day overwrites that day's record and updates the same dashboard. Third, it reports gaps rather than failing on them, so a missing export or a failed publish is stated in the output while the run still completes.